The infrastructure engineer at a comic-script formatting startup is away until Monday, and only he knows the identity-provider details. A colleague with the Admin role has begun registering the product so studios can pay for their own Claude usage, and a dialog box now asks for client authentication.

She can carry on without him. When creating an OAuth app for Linked billing (beta) in the Claude Console, she clicks **Skip for now** in that dialog, then **Skip for now** again on the **API authentication** screen. The Console creates the app, and the settings from both screens get filled in later.

Skipping postpones the work and doesn't remove it. Until the settings are complete, the app's page shows a warning about what to set up next, which gives the engineer his starting point on Monday.